**When could Claude Sonnet 3.5 first write responses as long as 8K tokens, and was that automatic?**

It started on July 15, 2024, and at first it was opt-in. From that date, Claude Sonnet 3.5 could generate outputs up to 8,192 tokens in length when the request carried a new beta header:

```
anthropic-beta: max-tokens-3-5-sonnet-2024-07-15
```

The header name is `anthropic-beta`, and its value ends with the release date. The requirement lasted about five weeks. On August 19, 2024, outputs of 8,192 tokens on Claude Sonnet 3.5 left beta, and the header was no longer required.